**Checking a mockup against the default Claude button**

A mockup passes if its logo measures 20 by 20 pixels with 10 pixels between logo and words, and the words are 14 pixels at weight 500 in the system's sans-serif font. Padding is 12 pixels at the sides and 8 above and below, corners have an 8-pixel radius, the border is 1 pixel, and the total height is 40 pixels. Those numbers describe the default Claude button for sign-in and Linked billing in Claude Platform OAuth, a Beta Service. They assume the default font size on a page with a 16-pixel root font size.